Firecrawl is a plugin listed in the Claude plugin marketplace. It integrates web scraping, crawling and search capabilities directly into Claude Code. According to its listing, Firecrawl turns any website into clean, LLM-ready markdown or structured data. The listing summarizes the plugin in one line: "Scrape, search, crawl, and map the web with a single command."